A product manager at a startup that sells a proxy for Model Context Protocol (MCP) traffic hears that large companies meet every month to talk about deployment trouble. He prepares a slide deck showing how his product fixes those troubles.

That deck does not belong in the MCP Enterprise Interest Group (Enterprise IG). Product-specific and vendor-specific solutions are out of scope there, and discussions must stay vendor-neutral and focused on protocol-level patterns. The group is not a venue for product pitches or vendor marketing.

He can still contribute as a practitioner. If he has seen context get lost when MCP traffic passes through a reverse proxy, he can describe that pattern and the requirement it implies for the protocol, without presenting his company's product as the answer.